No 400 comes back, and the retry is charged at the normal price as long as it has no appended assistant message. That is the outcome in one case for Messages API requests involving a fallback credit from a `limited` cloud sandbox, a sandbox with restricted network access in the Claude Managed Agents beta. Outside this case, the Claude API rejects the redemption with a 400 error and tells the caller to retry without the credit. The case is best-effort mode.